Whenever a request fails, a mapping startup's session importer throws away its progress and begins again from the first page. Most of those failures say to try again shortly, and the full restarts waste hours.

For two Compliance API 503s on the local session endpoints (sessions that run on users' machines), a restart isn't needed:

- "The local-sessions index is temporarily unavailable. Try again shortly."
- "Captured content is temporarily unavailable. Try again shortly."

Retry either one with exponential backoff, from 1 second doubling up to 60, and send the same `page` cursor. The failed request returned no data, so the cursor must not advance.

The two differ in how surely they clear. The index message reflects load or a backend condition and is transient. The captured content message is only usually transient: for an organization whose customer-managed encryption key cannot be used, it persists, so cap those retries.